To hand a Claude Design prototype to someone as a file, match the format to the scope. For one screen, choose PNG, PDF or HTML packaged as a .zip. For every screen in a single document, export one PDF containing all the artboards. For the complete prototype as a single HTML web page, go to Share > Export. All three are Export options.